**Anthropic's recommended breakpoint layout for computer use agents**

Anthropic's May 13, 2026 guidance for computer use with Claude splits the API's four prompt cache breakpoints (markers that end a cacheable prefix) one and three. One goes on the system prompt or the trailing tool definitions, which rarely change within a session. Up to three more go on the most recent tool results, where invalidation risk is highest and savings compound over long sessions. Those recent breakpoints advance each turn, and the previous iteration's breakpoints have to be cleared so the four-breakpoint limit is not overrun.